Pet owners message a veterinary clinic's triage bot for days about one sick animal, and the developer keeps chats short with a hand-written "summarize everything above" prompt. The bot runs on Claude Sonnet 5.5 through the Claude API. On-demand compaction, a beta feature of the Messages API, does this job: the application picks the moment, and Claude returns one signed `compaction` block holding a readable summary instead of a reply.

Only one beta header is required, `compact-2026-09-04`. The developer sends the conversation as it stands with that header and this parameter:

```json
"compaction": {"type": "summarize"}
```

The returned block then goes first in `messages`, unchanged, and the summarized messages are removed. Each later request that includes the block needs `compact-2026-09-04` too. Photos of the pet inside the summarized messages are gone afterward, so any still needed must be uploaded again.